# Worked example: porting a batch listing from synchronous to asynchronous Java

Message batches are listed in pages. The Anthropic Java SDK's `autoPager()` method hides the page boundaries: it delivers every item across all pages and fetches the next page when needed. Its return value is consumed differently depending on the client.

**Starting point.** The synchronous result is an `Iterable`, and `.stream()` turns it into a Java `Stream`:

```java
BatchListPage page = client.messages().batches().list();

for (MessageBatch batch : page.autoPager()) {
    System.out.println(batch);
}

page.autoPager().stream().limit(50).forEach(batch -> System.out.println(batch));
```

**First change: the call.** Inserting `async()` makes `list()` return a `CompletableFuture<BatchListPageAsync>`.

**Second change: the loop.** On the asynchronous page, `autoPager()` gives back an `AsyncStreamResponse`, so a `subscribe` callback replaces the `for` statement:

```java
CompletableFuture<BatchListPageAsync> pageFuture =
    client.async().messages().batches().list();

pageFuture.thenAccept(page -> page.autoPager().subscribe(batch -> {
    System.out.println(batch);
}));
```

**Third change: noticing the end.** The lambda above handles items only. To react to completion or failure, chain `onCompleteFuture()` and inspect the error, which is `null` on success:

```java
pageFuture.thenAccept(page -> page.autoPager()
    .subscribe(batch -> {
        System.out.println(batch);
    })
    .onCompleteFuture()
    .whenComplete((unused, error) -> {
        if (error != null) {
            throw new RuntimeException(error);
        } else {
            System.out.println("All batches listed");
        }
    }));
```

The other route is to give `subscribe` an `AsyncStreamResponse.Handler<>` that overrides `onNext(MessageBatch batch)` and `onComplete(Optional<Throwable> error)`. The batch types come from `com.anthropic.models.messages.batches`.